If one end customer's Claude API requests pass through several workspaces in your organization, the same customer ID can go on all of them. The case where this doesn't hold is a workspace with a different profile attached to it, and you have no way to swap out or remove such an attachment. Otherwise, per-workspace records are the wrong design, because a user profile is owned at the organization level.